**Reading a Claude search result citation as an address**

A `search_result` block carries your own text into a Claude Messages API request. It has a `source`, a `title` and a `content` array of text blocks. When citations are enabled and a supported model such as `claude-opus-5-6` uses that text, the response points back to it with a citation object that works like a postal address: one number names the building, and two more name the rooms.

The building number is `search_result_index`. To resolve it, walk through the request from start to finish and number each `search_result` block as you meet it, beginning at 0. The count never resets. If the first user message holds two results and a later tool result holds three, those five blocks are numbered 0 through 4.

The rooms are `start_block_index` and `end_block_index`, which mark a range inside the chosen result's `content` array. The start is 0-based and included, the end is excluded, and the end is always the larger number. All three fields are integers.

```json
{
  "type": "search_result_location",
  "cited_text": "Ferries leave the north pier every 40 minutes.",
  "source": "kb://ferry-timetable",
  "title": "North Pier Timetable",
  "search_result_index": 3,
  "start_block_index": 0,
  "end_block_index": 1
}
```

This citation refers to the fourth search result in the request and covers only its first text block. A result that holds just one text block is always cited with the pair 0 and 1.

The address also carries a label. `type` is fixed at `"search_result_location"` for every citation of a search result, and `source` and `title` are copied from the block you sent. Code can count on `source` being a string, but `title` may come back as either a string or null.